**Getting the one client in the Zoom Video SDK for Web**

An app built on the Zoom Video SDK for Web works through one client object, and asking for it several times never produces a second one, because the client is a singleton. The app imports the SDK from `@zoom/videosdk`, adding `{ VideoQuality }` as a named import when it needs that value. According to the Zoom plugin's video-sdk skill in Anthropic's knowledge-work-plugins repository, the call that yields the client and opens up the whole SDK is `ZoomVideo.createClient()`.

```javascript
import ZoomVideo from '@zoom/videosdk';

// Returns same instance if called multiple times
const client = ZoomVideo.createClient();
```